A developer of a photo-studio asset manager lets the server judge which tool calls may go ahead, and wants it to know that renaming and moving client galleries is desired. Where should that wish be written?

Under the `auto` tool permission in a Claude Managed Agents multiagent session (beta), the server decides on calls with regard to the client's intent. Intent comes from exactly two places, both sent on the primary thread, the session's main event stream:

- the text of your `user.message` events
- the description in a `user.define_outcome` event

The developer should state "rename and move the galleries" in one of those. Nothing in a subagent's thread counts as intent.

Other text isn't invisible, however. The server can still read other text in the session, and that text can influence a decision, even toward allowing a call.